Devraj is a contractor writing a dashboard for a retailer that uses Claude Tag in Slack. When a channel's on or off setting comes from the channel under another workspace, he wants to display both the Slack channel and the Slack workspace, and he needs the exact field names and formats.

In the `anthropic_beta_claude_tag_slack_channel` resource of Anthropic's public beta Terraform provider, `sources` reports the settings level each setting comes from. Its nested `slack_grid_channel.slack` object has two read-only String attributes:

```
sources.enabled.slack_grid_channel.slack.channel_id
sources.enabled.slack_grid_channel.slack.workspace_id
```

`channel_id` is Slack's identifier for the channel. It starts with `C` or `G`, such as `C0456EFGH`. `workspace_id` is Slack's identifier for the workspace the channel is in. It starts with `T`, such as `T0123ABCD`. Devraj gives the dashboard two columns, one for each value, and accepts both `C` and `G` as the first character in the channel column.